**Q: I already have a working `tools` list in Python from a normal tool-use agent. What's the least painful way to turn it into something Claude can call from code?**

Copy the list, mark the tools, and add the code execution tool. The Claude Cookbook tutorial on Programmatic Tool Calling (PTC), dated November 24, 2025, does those three things:

```python
import copy

ptc_tools = copy.deepcopy(tools)
for tool in ptc_tools:
    tool["allowed_callers"] = ["code_execution_20250825"]

ptc_tools.append(
    {
        "type": "code_execution_20250825",
        "name": "code_execution",
    }
)
```

PTC lets Claude write code that calls tools in the code execution environment, and `allowed_callers` marks which tools that code may call. You then pass `ptc_tools` as `tools` through the Claude API's beta messages endpoint. The loop opts in every tool, so narrow it if some of yours aren't safe for programmatic or repeated execution.